**We added prompt caching to our Claude support bot last week. How can I tell whether it's helping our throughput, and what else is worth caching?**

Open the Usage page in the Claude Console at `platform.claude.com/spending/api-usage` and watch your cache hit rate, then use it to tune your caching strategy. The rate matters because tokens read from the cache don't count toward the API's default input tokens per minute limit.

Good candidates are whatever repeats from request to request: system instructions and prompts, large context documents, tool definitions, and conversation history. For a support bot, that could mean its instructions, the product manual it consults, and the earlier turns of each chat. Effective caching can substantially raise actual throughput while your rate limits stay the same.